**Is the three-statement key policy for Claude CMEK set in stone, or are there situations where it has to look different?**

The standard AWS KMS policy for customer-managed encryption keys (CMEK) consists of `AccountRootAdmin`, `AllowAnthropicCMEKCrypto` and `AllowAnthropicCMEKDescribe`, and it changes in two situations.

The first is optional. You can limit the key to specific workspaces by listing those workspaces' compartment IDs in the policy.

The second is required. When you replace the policy on a key that already protects Claude data, the three statements aren't enough, and you have to add one more.

Keep the `kms:EncryptionContext:anthropic:org_uuid` condition in place as you edit, since verification fails without it.